Priya is the on-call administrator for a warehouse whose existing Model Context Protocol (MCP) server marks every failure as the worst possible kind. A single failed lookup looks the same as a total outage, and she has asked the developers for labels that she can trust.

The server uses MCP Logging to send structured log messages to clients, and its four higher severity levels separate these cases:

- `error`: error conditions, for example operation failures.
- `critical`: critical conditions, for example system component failures.
- `alert`: action must be taken immediately, for example when data corruption is detected.
- `emergency`: the system is unusable, for example in a complete system failure.

A failed lookup is an `error`, while a total outage is an `emergency`. Priya's request can also mention that Logging is deprecated as of protocol version `2026-07-28`; existing implementations SHOULD migrate to `stderr` (stdio transports) or OpenTelemetry.